**Worked example: mapping one BlueField-3 project to NVIDIA DOCA plugin skills**

Suppose an engineer has a new BlueField-3 (BF3) DPU and is writing a DOCA application that uses AES-GCM. The NVIDIA DOCA plugin in the Claude marketplace has a skill matching each of five tasks in this project.

**Task 1: bring up the platform.** Day-1 bring-up of BF3 falls to doca-bf3-deployment, which follows the classic RShim/BFB path. As part of it, bfb-install is used from the host to push a BlueField bundle (BFB) over RShim to the DPU.

**Task 2: write the AES-GCM code.** Hands-on DOCA AES-GCM work on a BlueField DPU or ConnectX NIC falls to doca-aes-gcm. This includes querying `doca_aes_gcm_cap_*` and configuring `doca_aes_gcm_task_encrypt` / `_task_decrypt`.

**Task 3: give the application flags.** The doca-argp skill covers DOCA Arg Parser CLI work, whether in a new DOCA-using app like this one or in a shipped sample. It handles adding, removing, or renaming flags, and wiring a sequence that starts this way:

`doca_argp_init` → register params → `doca_argp_start`

**Task 4: run the binary.** The engineer wants no container or kubelet, which is the case for doca-bare-metal-deployment. The DOCA-linked binary runs directly on the hardware, either bare-metal on BlueField Arm or on host x86 with a BlueField NIC over PCIe.

**Task 5: measure AES-GCM.** With DOCA 2.7.0 or newer, doca-bench runs `doca_bench` to measure throughput, bulk latency, precision latency, or maximum bandwidth. Besides AES-GCM, it covers RDMA, Compress, SHA, DMA, EC, Ethernet, Comch, and GPUNetIO.